A procurement analyst wants a new automated worker in Duvo to handle supplier requests. He would also like it tied to incoming work items, and he wants somewhere tidy to group such workers as their number grows. He wonders whether Claude has tools for building these things or only for watching them.

The Duvo plugin in the Claude marketplace covers creation as well as monitoring. In Duvo the worker is an agent and the work items are cases, and the plugin's agent tools include four names he should know. `createAgent` is the tool for making the agent itself. `createAgentCaseTrigger` creates a case trigger for an agent, and `createAgentFolder` creates an agent folder. The fourth, `consumeAgentSuggestion`, deals with agent suggestions.

The tools act on a Duvo workspace, so his first step is to add the Duvo plugin to Claude and connect that workspace.